**How does Access Transparency tell a person reading our prompt apart from a machine scanning it?**

The two take different paths inside Anthropic. People reach your covered content (eligible prompts and responses from the Claude Messages API or Claude Code) through internal tooling, and the tooling that can reach it is instrumented to emit an event on each view. Those events appear as `anthropic_access` activities in your Compliance API Activity Feed.

Anthropic's automated safety systems work elsewhere, in a secured pipeline that has no interactive human access, and their processing generates no `anthropic_access` events. Automated processing can initiate just one kind of event, the `cmek_preserve` preservation record.